**Q: I want a clean sandbox for every agent session instead of one long-lived box. What's the pattern on a self-hosted Claude Managed Agents environment?**

Split claiming work from executing it. `EnvironmentWorker.run()` polls the queue and runs tools inside a single process, so it's the wrong tool here. Use the mid-level work poller in a thin orchestrator that starts a fresh container, with environment variables injected, for each yielded `work` item. In Python, where `start_container` is your own function:

```python
async for work in client.beta.environments.work.poller(
    environment_id=environment_id,
    environment_key=environment_key,
    auto_stop=False,  # the container owns the stop call
):
    if work.data.type != "session":
        continue
    start_container(work)
```

The container's entrypoint is `ant beta:worker run` or `EnvironmentWorker(...).handle_item()`, and the latter is required when the session attaches memory stores.